To survive a broken Claude Messages API stream in Python, wrap the stream in `try` and add each piece of text to a variable such as `partial`. A dropped connection surfaces as `httpx2.TransportError` (Anthropic Python SDK 1.0 and later; older versions use `httpx`). An error event, or a request failing before streaming begins, surfaces as `anthropic.APIError`.

```python
import anthropic
import httpx2

client = anthropic.Anthropic()
question = "Explain what a load balancer does, in three short paragraphs."
partial = ""

try:
    with client.messages.stream(
        model="claude-opus-5-5",
        max_tokens=1024,
        messages=[{"role": "user", "content": question}],
    ) as stream:
        for text in stream.text_stream:
            partial += text
            print(text, end="", flush=True)
except (anthropic.APIError, httpx2.TransportError) as error:
    print(f"\n[interrupted: {error}]")
```